A recipe-planning service in Java picks its Claude model from the SDK's list of typed constants. The owner wants to try a newly launched model, but autocomplete shows no constant for it, and the developer assumes the work is blocked until a library update.

It can go ahead now. In the Anthropic Java SDK, the typed `Model.*` constants lag model launches, while the `MessageCreateParams` builder has a `.model(String)` overload that works for every model id. The developer passes the id as plain text, as with `"claude-opus-5-6"` here:

```java
import com.anthropic.models.messages.MessageCreateParams;

MessageCreateParams params = MessageCreateParams.builder()
    .model("claude-opus-5-6")
    .maxTokens(16000L)
    .addUserMessage("Suggest a dinner that uses lentils.")
    .build();
```

A string id is usable whether or not a matching constant exists in the installed SDK version.